**Turning an existing image into a session sandbox**

An image you already maintain can serve self-hosted Claude Managed Agents (beta) sessions if it provides `/bin/bash`. During the build, download the `ant` CLI release with `curl` and extract it to `/usr/local/bin`; that download is the build's only use of `curl`. The example pins `ARG ANT_VERSION=2.24.0` and falls back to `amd64` unless `TARGETARCH` equals `arm64`. Three closing instructions set the working directory, the volume, and the worker:

```dockerfile
WORKDIR /workspace
VOLUME /workspace
ENTRYPOINT ["ant", "beta:worker", "run"]
```

The result is the sandbox image that a spawn script launches for each session.